A platform engineer runs Claude Code with a model that Claude Code does not recognize. She asks for a very long generated migration file, and the reply is cut partway through. Her workaround has been to split such requests into several smaller ones by hand.

Claude Code 2.1.327, released November 17, 2026, improved long replies for this case. On unrecognized models, a reply cut at 32,000 output tokens continued with a limit of 128,000. Output tokens are the units in which the length of the model's reply is counted.

Two conditions applied: the model was one that Claude Code didn't recognize, and the reply had been cut at 32,000 output tokens. The continuation was larger but still had a limit, 128,000. The engineer can run `claude --version` to confirm that she has 2.1.327 or later before dropping her manual splitting.